**Unavailable Claude Console pages on Claude Platform on AWS**

**Members**, **Claude Code**, and **API keys** are the three Claude Console pages not available on Claude Platform on AWS. Each has a replacement. In place of **Members**, AWS IAM manages access. In place of **Claude Code**, the Console's **Usage** page shows Claude Code usage. In place of **API keys**, the AWS Console handles key management under **Claude Platform on AWS → API keys**.